At its default, `limits.stream_idle_timeout` is 5 minutes on a self-hosted Claude Managed Agents server. The limit comes into play when replies stream through a model gateway that buffers them, meaning that the gateway holds a reply back instead of passing it along as it arrives. Once buffering holds a reply past this limit, the server retries until the turn fails. Each of those attempts might be billed.